An account executive's day is scattered: proposals sit in folders on his laptop, customer threads run through the team's messaging app, shared documents live in cloud storage, and prospect research happens on the web. He wants an AI helper that can work in those places. Claude Cowork, Anthropic's desktop agent for people such as analysts, lawyers, account executives and marketers, is described in these terms. Anthropic's April 2026 article says that it "meets work where it already lives" and lists three places. The first is local files and folders. The second is connected apps like Slack and Google Drive. The third is the browser. If his messaging app is Slack and his storage is Google Drive, each part of his day falls within one of those three places.